**Q: Plugin author here. Can I nest subagent files in subfolders of my Claude Code plugin, and does that change what they're called?**

Nesting works, since Claude Code scans a plugin's `agents/` directory recursively, but it does change the identifier. A subfolder inside a plugin's `agents/` directory becomes part of the subagent's scoped identifier. In a plugin named `my-plugin`, a file at `agents/review/security.md` registers as `my-plugin:review:security`.

That behavior is unlike the project and user scopes. In `.claude/agents/` and `~/.claude/agents/`, the subfolder path doesn't affect how a subagent is identified or invoked, because identity there comes only from the `name` frontmatter field.